David Humphreys, Chairman and CEO of the shingle maker TAMKO Building Products, traces his company's use of AI back to its quality culture. He told Anthropic that for decades TAMKO has been built on the quality teachings of W. Edwards Deming and on Six Sigma. In his summary, both rest on one idea: "in manufacturing, variation is the enemy, and data is how you fight it." Humphreys said TAMKO did not treat generative AI as separate from how it already ran, and he called it the most powerful tool for fighting variation the company has ever had.